A home-renovation marketplace has acquired two smaller firms, and one developer must collect Claude spending from all three. The parent has a Console organization, one firm is on Claude Enterprise, and the other uses Claude Platform on AWS. All can use the beta Usage and Cost Analytics API (`GET /v1/organizations/analytics/usage` and `/cost`), each with a different credential.

The Console organization authenticates with an Admin API key or an `org:admin` OAuth token. The Claude Enterprise organization needs a key with the `read:analytics` scope. On Claude Platform on AWS, the IAM actions `ListAccountUsage` and `ListAccountCost` authorize the calls, and Admin API keys and OAuth tokens don't work.

AWS adds a coverage limit: a request includes only the workspaces in the region of the endpoint it was sent to. A firm with workspaces in two regions needs a request to each region's endpoint.